A routing layer for a customer-survey summarizer cares only about per-model throttles, yet its startup code fetches every limit and discards the unrelated entries in an `if` block. Claude's Rate Limits API can do that narrowing itself. The organization list endpoint and the workspace list endpoint both take an optional `group_type` query parameter, which restricts the response to one category, such as `model_group` or `batch`.

With an Admin API key in `ANTHROPIC_API_KEY`, the Python SDK call is:

```python
client = anthropic.Anthropic()

rate_limits = client.organization.rate_limits.list(group_type="model_group")

for entry in rate_limits:
    print(entry.group.type, entry.models)
    for limit in entry.limits:
        print(f"  {limit.type}: {limit.value}")
```

Iterating fetches further pages automatically. Each entry exposes its category as `entry.group.type`, its model strings as `entry.models`, and its caps as `entry.limits`.